`pathPattern` is a source type in `strictKnownMarketplaces`, Claude Code's managed plugin marketplace allowlist. It allows filesystem marketplaces, and it can sit alongside `hostPattern` entries that cover network sources. The required `pathPattern` field is a regex matched anywhere in the `path` of `file` and `directory` sources, so begin it with `^` to pin a prefix. This entry matches paths that start with `/opt/approved/`:

```json
{ "source": "pathPattern", "pathPattern": "^/opt/approved/" }
```